Computer use on macOS became stricter about keyboard input in Claude Code 2.1.323. It now refuses key chords, meaning keys held down together, that combine Space with Control or Space with Option. The release also extended the refusals to more system shortcuts that need the user's grant. The change was listed for macOS in the changelog of Claude Code, Anthropic's agentic coding tool.